**Q: Where can I read about the blind spots of the breaking-change check in anthropics/terraform-provider-anthropic?**

Look at `tools/tfcompat/README.md` in that repository. It explains how tfcompat, the Anthropic Terraform provider's breaking-change check, works and what it cannot detect. In outline, tfcompat builds the provider from the base and the head of a change, runs Terraform's validate and plan on the same configurations under both builds, and fails if the head rejects, replaces, or changes something the base did not. The `breaking-changes` CI job runs it on every pull request. For the limits of that comparison, `tools/tfcompat/README.md` is the file to read.